Midway through wiring a payroll tool to Intuit, a junior programmer has three questions: is the connection up, what are the authorization details, and what workspace is in play? The Intuit Developer plugin, which can be added to Claude from the claude.com marketplace, lists three tools whose names line up with those subjects:

```
Intuit_developer_connectivity_status
Intuit_developer_oauth_details
Intuit_developer_workspace_read
```

`Intuit_developer_connectivity_status` is named for connectivity status, `Intuit_developer_oauth_details` for OAuth details, and `Intuit_developer_workspace_read` for reading a workspace. OAuth is the authorization standard involved, and both OAuth setup and workspace selection appear among the steps of the onboarding flow that Intuit Developer guides users through for a first QuickBooks API call. These three tools sit alongside the plugin's app, sandbox and QuickBooks API tools.